**The redocly-cli skill (Redocly plugin for Claude)**

`redocly-cli` is a skill in the Redocly plugin on the Claude marketplace, and its subject is Redocly CLI. It covers using that tool with OpenAPI, AsyncAPI, Arazzo and Overlay descriptions and with Markdown docs. The skill is used when a user wants to lint, bundle, split or join an API description, or to apply decorators or overlays.